How often tickets get reassigned, and what each one costs to resolve, can be measured for any support operation, with or without a language model. Whether similar tickets are labeled the same way over time, how unusual tickets fare, and how good the model's explanations are belong to a different list, aimed at routing done by a large language model (LLM) such as Claude. Rerouting rate, cost per ticket, and routing accuracy are common criteria that might help either way, while classification consistency, edge case handling, and explainability score are standard criteria for LLM-based routing.